**Claude prompt cache, Ruby: can I get an entry that lasts an hour?**

Yes. With the Anthropic Ruby SDK, add `ttl: "1h"` to the `cache_control` hash that marks content for prompt caching. TTL means time to live, the lifetime of the cache entry. The `type` stays `"ephemeral"`, and the TTL value is the string `"1h"`.

```ruby
message = client.messages.create(
  model: :"claude-opus-5-6",
  max_tokens: 16000,
  system_: [
    { type: "text", text: long_system_prompt,
      cache_control: { type: "ephemeral", ttl: "1h" } }
  ],
  messages: [{ role: "user", content: "Summarize the key points" }]
)
```

The marker sits on the last block of the `system_:` array, the same place it goes when no `ttl` is given.